Does Bedrock's beta support for compaction reach Claude Mythos 5.2 and Claude Fable 5.2? For several variants it can't be assumed to. Both models are absent from what Anthropic documents for Amazon Bedrock under the on-demand, background and keep-tail kinds of compaction, and they are likewise absent for the compaction helper in the tool runner. An application that calls either model through Bedrock should be planned without depending on those four.